The company behind a stargazing almanac app already uses the Claude API under zero data retention (ZDR). Its night-by-night sky guides overrun a single reply, and the developer assumes that any way of pausing and finishing later would mean extra storage on the API side.

Resumable Messages, in beta with the header `anthropic-beta: resumption-2026-10-08`, are eligible for ZDR. When a long turn pauses, the API returns a resumption token to the client. Under ZDR the pause adds no retention, because the developer is the one who holds that token. The app keeps it, along with the request and the complete blocks, and sends it back within the 24 hours before it expires.

Two caveats remain. The chosen model's own data retention requirements still apply, and message threads and Message Batches aren't eligible for ZDR.